As a vendor-neutral standard, OpenTelemetry is supported by most observability platforms, and Claude's tracing is built on it. Teams can therefore view traces from the Claude API and the Anthropic SDK in the platform they already have. The standard has two core terms. A *trace* is the full record of one request through a system. A *span* is one step within that trace, such as a model request or a tool use.